**Instant hints at checkout, in very large numbers**

A grocery delivery app suggests substitutes when an item is out of stock. Shoppers are mid-checkout, so any delay is felt, and the app handles so many orders that the price of each request matters.

Claude Haiku 5.5 is the Claude model to start with when the need is the lowest latency and price. Latency here is the wait before the shopper sees a suggestion. The model's example use cases are real-time applications, high-volume intelligent processing, cost-sensitive deployments needing strong reasoning, and subagent tasks, where a helper agent handles part of a larger job.

The substitute feature is real-time, high-volume and cost-sensitive. Its developer implements it with Claude Haiku 5.5, tests thoroughly with actual orders, and checks whether the suggestions meet her requirements. She upgrades only if testing exposes a specific capability gap.